**My lead wants to see how we decided winners in our Claude API latency search and how much the testing cost. Where does that go in the write-up?**

Both go in a section called "the rules written beforehand". It's one of two sections that a measured latency search (many changes compared on an eval) adds to the standard latency-optimization report.

The rules are the five decision rules written down early, at the stage where you run the baseline, your current setup, and price the plan. List them in this section. Alongside them, give the budget that was approved and the amount that was spent. The budget here is the one for measuring, agreed in dollars and time, which is a separate thing from the cost limit per task.